Reading the role of a typed message calls for the method rather than the key in Claude API Ruby SDK v2 (API version `2026-10-21`). For an instance created through `.new`, converting with `to_h` yields a hash with no `:role`, and bracket access to `:role` gives `nil`. A line like `typed.map { _1[:role] }` thus returns nothing useful for such instances. The call that does return the role is `message.role`:

```ruby
roles = typed.map(&:role)
```